"Streaming tool calls: No more frozen spinners" belongs to the Claude Academy course "Tool use with the Messages API". The lesson presents streaming tool calls as the way to avoid a loading spinner that appears frozen. It is the second lesson in the group "Parallel and streamed tool calls", placed right after "Parallel tool calling: Cut the latency".